Six colors make up a default palette for company tear sheets: white #FFFFFF banner text on a navy #1F3864 banner (the same navy serves section header text), a #2E75B6 accent, #D6E4F0 table header fill, #F2F2F2 alternating row fill and #CCCCCC table borders. A firm may replace them, update the disclaimer text, or switch fonts, for example to Calibri, which the skill describes as standard at many banks. These adjustable defaults form the Style Configuration of the S&P Global plugin's tear-sheet skill in Anthropic's anthropics/financial-services repository.